The audit scope, `read:org_audit`, exists on Enterprise Admin API keys for security audits in Claude Enterprise, and it never writes or deletes. Creating a key that carries it is reserved for the primary owner. Read-only does not mean limited to settings: wherever the Compliance API is enabled, a key with this scope can also read members' chats, files, projects, artifacts, and session transcripts.